**I have full cluster access and did the whole Helm install. Finishing the connector setup in claude.ai is on me as well, right?**

That step belongs to an Owner (Owner or Primary Owner) of your Claude Enterprise organization. The deploying engineer handles the tunnel stack, and an Owner adds each MCP tunnel connector in claude.ai. Your job is to prepare what the Owner has to enter: the connector URL, the authentication settings to select, and the OAuth client ID if there is one. The URL joins the route name, the tunnel domain and the server's path, as in `https://docs.abc123.tunnel.anthropic.com/mcp`. Since every MCP server needs one custom connector, hand over those details for each server.